`server_tool_use` is the block that records each operation Claude performs with the Claude API's code execution tool, under an ID beginning with `srvtoolu_`. One of two result blocks answers it. Shell commands produce a `bash_code_execution_tool_result`, and file operations produce a `text_editor_code_execution_tool_result`. In either case the result's `tool_use_id` equals the `id` of the call. When Claude calls one of your client tools alongside code execution, the call comes back without its result, which arrives in a later response after you send your `tool_result` blocks.